Switching a Workspace from zero data retention to 30-day retention ends with accepting terms in a confirmation dialog, and retention stays off until they are accepted. To reach that dialog, an organization Admin, Owner, or Primary Owner logs in to the Claude Console, chooses a non-default Workspace in the dropdown menu at the top of the page, selects "Standard data retention (30-day retention)", and clicks "Save." All of this happens at platform.claude.com/settings/privacy, the Data retention page. The option is offered only to Claude API organizations that use zero data retention.